A developer who wants to ask a series of questions about one long document can cache the document in the system prompt and move a cache breakpoint, the `cache_control` marker, to the latest user message on each request. In the Anthropic Python SDK, that latest message looks like this:

```python
{
    "role": "user",
    "content": [
        {
            "type": "text",
            "text": "What is Netherfield Park?",
            "cache_control": {"type": "ephemeral"},
        }
    ],
}
```

This technique is incremental prompt caching. A worked version using `claude-sonnet-4-5`, four questions and the roughly 187,000 tokens of Pride and Prejudice appeared on August 14, 2024 in the Claude Cookbook under the title "Prompt caching through the Claude API".